**Prompt review: the revision step in an article-writing chain for Claude**

*Change under review.* The article generator used to make one request to Claude. It now chains two requests, meaning it runs them in sequence: one produces a draft and the next cleans it up. The new second prompt is sent together with the draft:

```text
Revise the article provided below. Follow these steps to rewrite the article: 1. Identify any location where the text identifies the author as an AI and remove them 2. Find and remove all emojis 3. Locate any cringey writing and replace it with text that would be written by a technical writer
```

*Comment 1: the motivation holds up.* The ticket describes a complex writing task with many constraints, and it reports that Claude was not consistently meeting all of them. Both conditions are cases where chaining is especially useful.

*Comment 2: the instructions are concrete.* Each numbered step names something to find and says what to do about it: remove mentions of AI authorship, delete emojis, and replace cringey passages with the kind of text a technical writer would produce.

*Comment 3: an imperfect draft is acceptable.* A teammate asked whether the first response needs to be clean for this design to work. It does not. The generate-then-revise pattern succeeds because the follow-up hands Claude a clear, well-bounded improvement job, even when the initial response missed some requirements.

*Comment 4: the scope is right.* A central benefit of chaining is that each request keeps Claude on one aspect of the overall task. This prompt deals only with revision and leaves composing the article to the first request.

*Verdict.* Approved.